Thinking on Claude Platform is not configured the same way for every Claude model. The configuration is defined per model, and only some models can run without thinking. The Models API lets a developer check which models those are. Code that switches between Claude models therefore needs to account for the thinking configuration of each model that it calls.